A data analyst at an online furniture retailer has settled the headline number at the top of a new product dashboard. Three rows below it are still blank, and he wants to know what each should contain.

Anthropic's product-management plugin, in the anthropics/knowledge-work-plugins repository on GitHub, includes a metrics-review skill that spells this out. Row two is the L1 scorecard. L1 metrics are health indicators like activation, retention and revenue, and each key metric appears with four items: current value, change, target and status. Row three covers key funnels or conversion metrics, drawn as a visual funnel that shows drop-off at each stage. For the retailer, that could mean the steps from browsing to purchase. Row four is for recent experiments and launches, listing active A/B tests along with recent feature launches and their early metrics.